**Passing context to a subagent (Claude Agent SDK)**

An error message the main agent saw earlier, a path it located, or a decision it reached will not follow automatically into an ordinary subagent. Such details need to be written into the Agent tool's prompt string, since the subagent runs in its own fresh conversation. The one subagent type that carries over the parent conversation is called a fork.